**Go SDK: streaming counterpart for a Messages call?**

*Which method, which params? Minimal example, please.*

The method in the Claude API Go SDK is `client.Messages.NewStreaming`. It takes a context and an `anthropic.MessageNewParams` value, and it returns a stream object that you read events from. Fill in `Model`, `MaxTokens` and `Messages`:

```go
stream := client.Messages.NewStreaming(context.Background(), anthropic.MessageNewParams{
    Model:     "claude-opus-5-6",
    MaxTokens: 64000,
    Messages: []anthropic.MessageParam{
        anthropic.NewUserMessage(anthropic.NewTextBlock("Write a haiku")),
    },
})
defer stream.Close()
```

`Messages` is a slice of `anthropic.MessageParam`. Here the single user turn is built by wrapping `anthropic.NewTextBlock` in `anthropic.NewUserMessage`. The call assigns one value, `stream`, and you check for failures later with `stream.Err()`, once you have finished reading events.